# Memo to a new teammate: before your first `/claude-api hillclimb` run

You asked what to set up before letting Claude Code look for a cheaper Claude API configuration. The Claude API skill's `hillclimb` command runs that search for you. Run it after the skill's `cost-optimize` command, and start it in the directory that holds our evaluation:

```text
/claude-api hillclimb
```

Two preparations decide whether we can believe the answer.

First, set aside a held-out split, meaning tasks that the search never reads. The search judges adoption on that split, so a change that only fits the tasks it saw gets caught at confirmation. Anthropic's run on the tau2-bench retail benchmark caught its prompt edits this way.

Second, run the starting configuration several times before anything changes. In Anthropic's measurements, identical runs of one configuration came out several tasks apart. The search has an adoption gate, the test a change must pass to be kept, and the repeats give that gate a noise bar.

Keep your expectations modest when you report back. Anthropic ran two searches on tau2-bench retail, both on earlier models. One began at Claude Opus 5 and arrived at Claude Sonnet 5 with `low` effort, 61% cheaper and within 2 points. The margin was thin, though: the pass rate stayed inside the band set before the search by only a fraction of a task, and it finished under the stricter floor that the search applied to its own verdicts. The other search began from the lower-cost model at default effort and kept no change at all. Either outcome is possible for us, so include the margin and the baseline spread next to any saving you quote.